On a `self_hosted` Claude Managed Agents environment (beta, Claude API), sandbox-routed tools are executed by the client rather than the server. A call should be run in only two cases: its `evaluated_permission` is `allow`, or a `user.tool_confirmation` has already allowed it. Once such an agent-toolset tool finishes, the client posts its result to `/v1/sessions/{session_id}/events` as a `user.tool_result` event, a type that is not valid on any other kind of environment.